At a comic-book subscription service, the Claude assistant's prompt sits inside a one-off PHP script that an engineer runs by hand. The team would like that configuration to live in the repository as files of its own.

That is the recommended arrangement for Claude Managed Agents. Agents (the `model`, `system` and `tools` settings) and environments (the configuration that sessions run in) are defined as version-controlled files, and the Anthropic CLI syncs them:

```bash
ant apply
```

The CLI then handles creating and updating, while the PHP application only starts sessions, passing the stored agent ID to `$client->beta->sessions->create`.

In-code creation with `$client->beta->agents->create` and `$client->beta->environments->create` remains available in the Anthropic PHP SDK for cases where provisioning must be programmatic. Even then, the create call belongs in setup and stays out of the request path.